When a user profile on Claude Platform needs Enterprise Frontier Safeguards (EFS) approval, or you want to check on an approval that is still pending, the person to reach depends on whether you have an Anthropic account team. If you do, bring the request or follow-up to them. If not, the route is https://claude.com/contact-sales, where you reach the Anthropic sales team.